**Noticing that Claude wants a tool run**

After a Claude API call returns, a support application must decide whether to show text or execute a function such as a quote calculator. Anthropic's Python example on `claude-opus-5-6` looks at the final content block, index `-1`, of the response:

```python
response_message.content[-1].type == "tool_use"
```

When the comparison is true, that same block tells the application which function to run (`name`), which arguments to pass (`input`), and which identifier to keep for returning the result (`id`). The block carrying these three fields has the type `tool_use`.